**`ExitPlanMode` (Python Agent SDK)**

`ExitPlanMode` is a built-in tool with a single optional input, `plan`, the plan to show the user for approval. Its output repeats the presented plan in `plan`. `isAgent` is True when a subagent made the call, `filePath` appears when the plan was saved to a file, and the optional `hasTaskTool` reports whether the Agent tool is available in the current context.

```python
# Input
{"plan": str | None}

# Output (selected keys)
{
    "plan": str | None,
    "isAgent": bool,
    "filePath": str | None,
    "hasTaskTool": bool | None,
}
```